To join or start a Zoom meeting through the Android Meeting SDK, an app has to identify which meeting it means. That identifier can be taken from a Zoom invite, looked up in the web portal, or retrieved through the Meetings API. The Zoom plugin for Claude, found under `partner-built` in the anthropics/knowledge-work-plugins repository, assigns it to the environment variable `ZOOM_MEETING_NUMBER` in its Android Meeting SDK reference.